A drafted email is not a scheduled email, and the owner of a made-up HVAC company is told which one he has. His Jul 11 message, a text-only note with the subject "Your service plan renews Aug 1," has been written but is not sitting in any queue. He is asked to paste it into his own email tool whenever he is ready. This exchange belongs to the Okonkwo Mechanical worked example for the social-content-engine skill in Anthropic's small-business plugin, published in the knowledge-work-plugins repository.